**Q: Publication and data sharing rules a study must follow, per the clinical-trial-protocol skill's template?**

`FDA-Clinical-Protocol-Template.md`, in the clinical-trial-protocol skill of Anthropic's anthropics/healthcare repository, says the study must comply with:

- the NIH Public Access Policy
- the NIH Policy on the Dissemination of NIH-Funded Clinical Trial Information
- the Food and Drug Administration Amendments Act of 2007 (FDAAA)
- the Clinical Trials Registration and Results Information Submission rule
- the NIH Data Sharing Policy, if applicable
- the NIH Genomic Data Sharing Policy, if applicable
- the NIH Data Sharing Policy and Implementation Guidance
- any other relevant policies, such as a data sharing or publication policy specific to an NIH Institute or Center (IC)